An operations lead supporting a mergers team has three complaints on her desk. The analysts spend too long on sale documents, the slides take ages to fill, and keeping up with live transactions is messy. She wonders whether one tool covers all three.

The Investment Banking Plugin, in Anthropic's `anthropics/financial-services` repository, sorts its features into three groups that line up with her list:

- **Deal Materials** covers CIMs (Confidential Information Memorandums), teasers, process letters and buyer lists.
- **Presentations** covers strip profiles, which are information-dense company profiles for pitch books, and pitch decks with branded templates.
- **Transaction Support** covers merger models, deal tracking and data packs.

She sends the document complaint to the first group, the slide complaint to the second, and the tracking complaint to the third. The repository says that its outputs are staged for human sign-off.